**How does Rampify help me decide what content to write next?**

Rampify, the SEO plugin in the Claude marketplace, plans content from real demand in four steps. You research keyword volumes for your market. You cluster those keywords by the page that should rank for them. You weigh each need against what Google and its AI Overview already show. Finally, you file a content spec, which is a document listing what the page must cover. Keyword volumes are data that Rampify buys, so that step uses Rampify's data credits.